**Q: For ELISA data exported from SoftMax Pro, I'd guess the instrument-data-to-allotrope skill has a special ELISA enum value, different from the plate reader one. Is that so?**

No, the value is the same. The skill, part of the Bio-Research plugin in Anthropic's knowledge-work-plugins repository, lists Molecular Devices SoftMax Pro under both plate readers and ELISA/immunoassay as `MOLDEV_SOFTMAX_PRO`, for .txt files. BMG MARS also appears in both categories, as `BMG_MARS` for .csv and .txt files. These identifiers are values of the `Vendor` enum in the allotropy library, which provides the native parsers. The ELISA/immunoassay category has two other entries: MSD Discovery Workbench (`MSD_WORKBENCH`, .txt) and MSD Methodical Mind (`METHODICAL_MIND`, .xlsx).